**Q: Why does it matter so much where a missing-data warning sits in a draft from the ticket-deflector skill in Anthropic's small-business plugin?**

Because a poorly placed warning can let a false statement reach the customer. The skill's gotchas file gives the scenario: PayPal has no matching transaction, yet the draft says "your refund of USD 64.00 is being processed." In that case, the file says, the owner will send a false claim. Its rule is that data gaps, meaning information Claude could not find, "must be visible at the point they affect the message." For that reason the skill has Claude put a bracketed note inside the affected sentence of the draft rather than in a footnote after it.